Close Day 4 (T+4) is the soft close day in the month-end checklist of the `close-management` skill in Anthropic's finance plugin. The soft close is the point at which all journal entries are finalized. The day's other tasks are posting tax provision entries (income tax, sales tax, property tax), completing the equity roll-forward (stock compensation, treasury stock), generating draft financial statements (P&L, balance sheet, cash flow), performing detailed flux analysis with variance explanations, and management review of the financial statements and key metrics.